Forty-four percent of surveyed organizations expected AI agents to bring greater efficiency or faster task completion within 12 months, making it the most commonly anticipated measurable outcome. Smaller shares anticipated better quality or accuracy of outputs (37%), improved customer satisfaction (35%), gains in employee productivity or capacity (34%) and cost savings (32%). The ranking was published on claude.com in the 2026 State of AI Agents Report.